Which key goes in the terminal? A developer at a wine importer has a Claude API key in a password manager and a freshly installed agent server on the company cluster, forwarded to port 8400. He wants to create a label-translation agent from the command line.

For a self-hosted Claude Managed Agents server, the `ant` CLI needs two environment variables: the forwarded address and the server API key. That key was generated during installation and is stored in the `cma-server-keys` Secret. It is separate from the Claude API key, which the server uses for model calls. With the port-forward running in one terminal, run this in a second:

```bash
export ANTHROPIC_BASE_URL=http://127.0.0.1:8400
export ANTHROPIC_API_KEY=$(kubectl -n cma-server get secret cma-server-keys -o jsonpath='{.data.CMA_SERVER__API_KEY}' | base64 -d)
```

These object names apply to a new install. If the server values file has `earlierNames: true`, the names differ and the earlier ones must be substituted.